Knowing who an API key acts as does not reveal where it can be used, so the Claude Admin API reports identity and reach separately on every key. Reach limited to one workspace shows up as `{"type": "workspace", "workspace_id": "wrkspc_..."}`, while `{"type": "organization"}` marks a key that can work in several workspaces. Those values sit in the `scope` field, and the identity sits in `principal`. This Python SDK loop prints both.

```python
client = anthropic.Anthropic()

for api_key in client.organization.api_keys.list(limit=10):
    print(f"{api_key.id}: {api_key.principal} / {api_key.scope}")
```